**How do I get rid of a worktree that Claude Code keeps leaving behind?**

I assumed Claude Code would eventually delete every old subagent worktree, but one has been sitting there with some leftover files in it. What's the manual way?

Claude Code's periodic cleanup sweep deliberately skips some worktrees, for example ones that still hold changed files, untracked files, or unpushed commits. You delete those with git:

1. Run `git worktree remove` on the worktree.
2. Add `--force` when it contains uncommitted changes or untracked files.
3. Should git refuse because of a lock, run `git worktree unlock` on the worktree first and then retry the removal.

One warning: if you later pass the same name to `--worktree`, Claude Code overwrites the `worktree-<name>` branch without checking for unmerged commits. Push or merge them beforehand.